# Which questions can CloudTrail Event history answer about an EFS bucket?

An organization that uses an Amazon S3 bucket as customer-owned storage for Enterprise Frontier Safeguards (EFS, in beta) gives Anthropic IAM roles to assume. AWS CloudTrail in the customer's own account records every assumption. The table sorts common questions by whether **Event history** can settle them as it comes.

| Question | Answerable? | Reason |
| --- | --- | --- |
| When did Anthropic last assume a role? | Yes | Each assumption is recorded, and no setup is needed. |
| What kind of work was the session for? | Yes | The record's source identity names it, and later calls in the session carry it as well. |
| What happened four months ago? | No | The records are kept for 90 days. |
| Which objects were read, written or deleted? | No | These are Amazon S3 data events. |
| Why is the list empty in `eu-west-1`? | Change region | One region shows at a time, and the records are in `us-east-2`. |

Object-level activity becomes available when data event logging is turned on for the bucket. AWS charges for that logging, unlike the role records, which need nothing turned on.

Refused requests take more interpretation. **Test setup**, the check that moves a bucket out of **Needs setup**, and Anthropic's daily check both send requests whose external ID or source identity is missing or incorrect. The roles must reject these, so such entries are normal. Compare two values in any refusal: the external ID and the source identity. When the external ID is yours and the role accepts that source identity, the refusal is unexpected, and an AWS organization policy blocking Anthropic is a possible cause.